When earlier turns of a Claude API conversation have been rewritten on a model with preserved thinking, enforcement has two outcomes: the request fails (`"error"`) or the reasoning after the edit point is lost (`"drop_block"`). A request picks between these two values under the `thinking-binding-controls-2026-08-01` beta header, using a key inside `thinking.block_binding` whose exact name is `prefix_mismatch_behavior`:

```json
"block_binding": {"prefix_mismatch_behavior": "drop_block"}
```